The HTML dashboard produced by `tres-recon-gaps`, a skill in the TRES Finance plugin for Claude Code, has a dark financial dashboard aesthetic. Its sticky header shows the target date of the reconciliation and a refresh timestamp badge. Five metric cards summarize the gaps between ledger and on-chain balances: net fiat gap, positive gap count, negative gap count, asset group count and pending transaction count.